**Worked example: a 5xx breach on a claim status endpoint**

This example from Stage 6: Maintain of Claude Academy's AI-native SDLC playbook follows a Claude monitoring agent through one incident. The metric is the rate of 5xx errors on an insurer's claim status endpoint. Its config, bands.yaml, is the playbook's CI test failure rate file with only the first line changed from `metric: ci_test_failure_rate`:

```yaml
metric: status_5xx_rate
baseline: rolling_30d
rules: western_electric
tiers:
  1sigma: { action: log }
  2sigma: { action: diagnose,
            tools: "Read,Grep,Bash(gh run view *)" }
  3sigma: { action: propose,
            routes: [pull_request, runbook:rollback-deploy] }
```

**13:52.** Customers see claim status in a portal panel that caches each answer for 60 seconds. A release sets that cache to zero. Every page view now reaches claims-core, the older system behind the endpoint, which allows 50 requests a second and starts refusing them.

**14:00.** The hourly scheduled job runs the detection script, which prints:

```json
{"tier": "3sigma", "rule": "reading above 3 sigma", "reading": 1.9, "mean": 0.2, "sigma": 0.02}
```

Sigma is the standard deviation of the readings. The job looks up the printed tier in bands.yaml and starts Claude with that tier's tools or routes. For the propose tier, the allowlist holds `gh pr create` and the one command that triggers the runbook.

**The action.** The agent has two routes. A release went out minutes before the breach, so it runs the rollback-deploy runbook, which was approved in advance.

**The write-up.** The agent records its findings as intent.md, in the format that a person would use in Stage 1: Plan. The file gives the anomaly and its evidence, a proposed outcome, the affected systems and open questions, and it enters the pipeline like any other work.